Anthropic's pre-built Agent Skills number four, each aimed at a document format and ready for immediate use:

* `xlsx` (Excel): create spreadsheets, analyze data, generate reports with charts
* `pptx` (PowerPoint): create presentations, edit slides, analyze presentation content
* `docx` (Word): create documents, edit content, format text
* `pdf` (PDF): generate formatted PDF documents and reports

They are offered on claude.ai, the Claude API and some cloud platforms, but not in Claude Code. On the API they need the code execution tool, whose container they run in.